**How do I generate request headers dynamically for a remote MCP server in Claude Desktop on 3P, and what if they clash with my static ones?**

Set `headersHelper` on the server's `managedMcpServers` entry. The value is the absolute path to an executable, and that executable must print a JSON object of HTTP headers on stdout, for example:

```json
{ "Authorization": "Bearer <token>" }
```

The app merges this output over the entry's static `headers`. If both define the same header, the helper's value wins. One caveat on delivery: a `headersHelper` value that comes from a bootstrap server applies only after the user approves it, unless machine-scoped device management set that server's address or `trustBootstrapDelivery` overrides the default.